**Q: I'm new to Datadog RUM. How would I search for error events from one application through the API?**

Use `POST /api/v2/rum/events/search`. The Datadog API reference in the `datadog-api` skill of Anthropic's claude-tag-plugins repository describes it as a search over RUM events, which cover sessions, views, actions, errors and resources. It gives the body's shape in shorthand, where `filter` holds the query string and the time range:

```
{"filter":{"query","from","to"},"sort","page"}
```

For the `query` field, the reference shows this example, with `<id>` replaced by the application's ID:

```
@type:error @application.id:<id> @error.source:source
```

That query filters on three attributes: the event type `error`, the application ID and the error source.